**Result events and the limits of timing**

A result event for a tool call appears at most once on the stream of the thread that made the call. In a Claude Managed Agents (beta) session with async tools, your client, the server or a script may have written a custom tool call's result. Timing settles only one case: a result that appears before you send yours isn't yours. For a result that appears afterward, the call ID doesn't show who wrote it.